`/claude-api cost-optimize` targets spend, and its sibling `/claude-api latency-optimize` targets response time. Each is a claude-api skill workflow meant for use with an eval in place, such as one produced by `/claude-api build-eval`, and each carries the same condition: the Claude app's quality has to hold while the number comes down. When a new eval is handed over, the user's reason for wanting it decides which of the two is suggested.